**Comparing three kinds of secret material on Claude Platform on AWS**

Vault credentials, webhook signing secrets and encryption keys are each governed differently by the AWS IAM actions of Claude Platform on AWS (namespace `aws-external-anthropic`).

**Vault credentials are folded into the vault's actions.** One action, `UpdateVault`, covers creating a credential (`POST /v1/vaults/{id}/credentials`), changing it (`POST /v1/vaults/{id}/credentials/{id}`), archiving it (the same path plus `/archive`) and removing it (`DELETE /v1/vaults/{id}/credentials/{id}`). It is also the action for editing the vault through `POST /v1/vaults/{id}`. To list a vault's credentials or fetch one, a caller needs `GetVault`; `ListVaults` does not reach them.

**Webhook signing secrets have an action of their own.** `POST /v1/webhooks/{id}/regenerate_signing_secret` requires `RotateWebhookSecret`. A role that edits webhooks with `UpdateWebhook` (`POST /v1/webhooks/{id}`) cannot regenerate the secret on that grant alone. The remaining webhook actions are `CreateWebhook` for `POST /v1/webhooks`, `ListWebhooks` for `GET /v1/webhooks`, `GetWebhook` for `GET /v1/webhooks/{id}` and `DeleteWebhook` for `DELETE /v1/webhooks/{id}`.

**Encryption keys belong to the Admin API and have a console path.** External key routes are one of only four Admin API groups available on this platform, next to workspaces, telemetry destinations and the Usage and Cost Analytics API. An administrator who prefers not to call the API can register and attach keys in the Claude Console. Workspaces offer a similar choice: they can be created, updated or archived in the AWS Console, or in the Claude Console by someone with the Admin role.